# Annotated log: three failed structured outputs requests

These log lines come from a service that calls the Claude API with structured outputs, which constrain Claude's JSON to a schema that the API compiles. All three failures involve compilation. Some rules and limits differ on Claude 5.5 and earlier models.

```text
A  400  Schema is too complex for compilation.
B  429  rate_limit_error  schema_compilation_rate_limit_exceeded
C  529  overloaded_error
```

**Line A.** The schemas in this request, taken together, went past internal limits on compiled size. The request carried far fewer than the 256 tools with `strict: true` that a request may hold, but meeting that explicit limit does not ensure compilation. The remedy is a simpler schema, which is also the remedy when compilation hits its 180-second timeout.

**Line B.** This one arrived before Claude ran, on a request with a JSON output schema. The organization had spent its share of compile time, which can happen when it sends many different schemas. The rejected schema had compiled successfully before, and that offers no protection once the share is gone. Try again later, or cut the number of distinct schemas.

**Line C.** The API was busy compiling schemas and returned the error before Claude ran. Trying again later is the response. The platform matters when you read a 529: on Amazon Bedrock and on Claude Models on Google Cloud (Google managed), an exhausted share of compile time returns a 529 where line B shows a 429.

**If these requests were in a batch.** For the errors on lines B and C, the API itself keeps retrying the request until the batch expires. A live request needs your own retry.